"Session failed to start: the session container never connected — please try again" is a Claude Tag error that appears in a Slack thread before any work begins. The session's compute container, which is where the session runs, didn't come up in time. The failure is transient. Mention Claude in the same thread to retry, and if the retry works, the session starts and Claude begins the task.